If a C# file that calls the Claude API imports only message types, the compiler will not find the client class or the top-level options of Anthropic's official C# SDK. Neither lives under the `Models` namespaces. The fix is to import the root namespace, whose name is simply `Anthropic`, since that is where `AnthropicClient` and the top-level options are placed.

```csharp
using Anthropic.Models.Messages; // non-beta message types
using Anthropic;                 // adds AnthropicClient, top-level options
```